**How do I list Claude Message Batches on Google Cloud with the Anthropic managed offering, and where does the workspace go?**

The workspace goes in the URL path, along with the project. On Google Cloud (Anthropic managed), the List Message Batches request is sent to `claude.googleapis.com`, with `/v1/messages/batches` placed after `/invoke`. Authentication uses a gcloud access token as the bearer token:

```bash
curl https://claude.googleapis.com/v1/projects/$ANTHROPIC_GOOGLE_CLOUD_PROJECT/locations/global/workspaces/$ANTHROPIC_GOOGLE_CLOUD_WORKSPACE_ID/invoke/v1/messages/batches \
    -H 'anthropic-version: 2026-10-21' \
    -H "Authorization: Bearer $(gcloud auth application-default print-access-token)"
```

Set `ANTHROPIC_GOOGLE_CLOUD_PROJECT` and `ANTHROPIC_GOOGLE_CLOUD_WORKSPACE_ID` before running it. The location segment in this URL is `global`, and the token comes from `gcloud auth application-default print-access-token`.